The newest module of a campus dining app writes daily menu blurbs, and its author built it on OpenAI's Responses API. A teammate wants to include Claude in a model comparison and assumes that swapping the base URL will be enough.

That module needs one more change. Claude's OpenAI SDK compatibility layer, which lets an official OpenAI SDK reach the Claude API, does not support the Responses API (`POST /v1/responses`). It serves Chat Completions (`POST /v1/chat/completions`), so the call has to be rewritten in that form. With the OpenAI Python SDK:

```python
import os

from openai import OpenAI

client = OpenAI(
    api_key=os.environ.get("ANTHROPIC_API_KEY"),
    base_url="https://api.anthropic.com/v1/",
)

response = client.chat.completions.create(
    model="claude-opus-5-6",
    messages=[{"role": "user", "content": "Write a blurb for lentil soup."}],
)

print(response.choices[0].message.content)
```

Here the key is a Developer API key from the Claude Console, and `claude-opus-5-6` is the Claude model under test.